Claude Opus 4.7 gets its own starting resolution in Anthropic's May 13, 2026 guide to computer and browser use. While 1280x720 is the general default for screenshots, Anthropic recommends beginning with 1080p on this model. It gives two reasons: 1080p brings a meaningful quality lift over 720p, and it provides a good balance between token use and performance.